Nobody at a brewery-inventory chat assistant remembers how its AWS account currently handles stored Claude requests, and the person who configured it has left. The team is about to tighten the setting for qualifying business customers and has no record of the value being replaced.

They're setting up zero data retention (ZDR) on Amazon Bedrock, which involves switching the account's data retention mode to `none`. The present mode on the `bedrock-runtime` endpoint is one AWS CLI call away:

```bash
aws bedrock get-account-data-retention --region us-east-1
```

Run it before the switch and write down the result. If a later test request returns a `ValidationException` about the retention mode, that noted value is what gets set again, alongside contacting the Anthropic account team. The step is done in each AWS region in use, and `bedrock-mantle` has a separate setting.